**Q: Which credentials do I need to have in hand for a Zoom Meeting SDK app in React Native?**

The preflight runbook in Claude's partner-built Zoom plugin lists three groups of credentials to confirm for a Meeting SDK React Native integration. First come the Meeting SDK app credentials, which are the Client ID and Client Secret. Second is the Meeting SDK signature, a JWT, which the runbook specifies is generated on the backend. Third are the meeting identifiers, `meetingNumber` and the password.

One more item is conditional. A ZAK, the credential the runbook ties to host start flows, is included when that flow needs it, that is, when the user starts the meeting as host.